`platform.claude.com/settings/workspaces` is the address of the Workspaces page, where workspaces are created and managed in the Claude Console. An organization admin, the only role that can create a workspace, clicks **Create workspace** there and lands on `platform.claude.com/settings/workspaces/new`. The admin enters a workspace name, selects a color that identifies the workspace visually, and clicks **Create workspace** to finalize it.